A construction-estimating product is changing only its Amazon Bedrock side, or so the engineering lead assumes. The Anthropic organization picked for the job also serves contractors through workspaces on Claude Platform, eligible and ineligible customers mixed together.

Accepting the terms for zero data retention (ZDR) for end customers can reach those workspaces as well. It happens when two conditions hold: the chosen organization has Legacy ZDR, and it also serves end customers on Claude Platform. In that case, accepting the terms turns on ZDR there too, in every workspace without 30-day retention.

On the models that the terms cover, ZDR may be offered only to eligible business customers, and the rest stay on standard retention. The lead therefore checks for Legacy ZDR before starting and separates the Claude Platform traffic first. The admin accepts the terms only after that.